To know where to resume, a new session looks for the first unticked box under Status and after that the first unticked item in the worklist. That is the rule in PLAN.md, the plan for the support-desk example run of anthropics/single-agent-loop-kit. Both of its boxes are already ticked: "Verdicts agreed with the person (end of step 0)" and "Main eval agreed and baseline measured (end of step 1)". The agreed verdicts sit in a table, one per agent, chosen from main, merge, fold, as-tool and keep, with a single sentence of reasoning, code or trace evidence, and a confidence rating beside each.